Searching old emails and billing PDFs has turned up nothing. The developer of a museum audio-guide script generator needs the identifier of her company's Anthropic organization so that an AWS encryption key can be tied to it, and she can't recall ever seeing one.

The key policy for customer-managed encryption keys (CMEK) with AWS KMS uses the Anthropic organization ID, and it can be copied from either of two places:

- **Claude Console:** the Organization page at https://platform.claude.com/settings/organization.
- **claude.ai:** the **Organization and access** page under **Organization settings**.

What goes into the policy is the UUID without the `org_` prefix, in place of the `<ORGANIZATION_UUID>` placeholder. If a colleague is creating the AWS KMS key rather than her, she passes the ID along, since whoever creates the key needs it.